**The `disableDeepLinkRegistration` setting in Claude Code**

`disableDeepLinkRegistration` is a setting added in Claude Code 2.1.83 on March 25, 2026. It prevented Claude Code from registering the protocol handler for `claude-cli://`, the scheme used by Claude Code deep links. The same release also changed registration on Linux, where Claude Code began to respect `XDG_DATA_HOME` when registering that handler.